**Q: If I use the code execution tool, don't I also have to wire up bash and file handling on my end so that Claude can work inside the sandbox?**

No. The Claude API's code execution tool is a server-side tool: an Anthropic-hosted container that already has file and bash sub-tools built in. Nothing executes on the client, so there is no shell runner or file handler for you to supply for work inside that container.

You may be thinking of the standalone bash and text editor tools. Those are client-side, and your own code executes their calls. Code execution is the one to choose when Claude needs to run code in a sandbox that you don't want to manage.